**Where does the forward proxy address go in the MCP tunnel Helm values?**

*Claude Enterprise MCP tunnel on Helm, synced by Argo CD, already running. Which keys?*

It goes in two places in `values.yaml`: `setup.extraEnv` for the setup component and `tunnel.client.extraEnv` for the tunnel client.

```yaml
setup:
  extraEnv:
    - {name: HTTPS_PROXY, value: "http://proxy.example.corp:3128"}
tunnel:
  client:
    extraEnv:
      - {name: HTTPS_PROXY, value: "http://proxy.example.corp:3128"}
```

Merge these into the file you have. Where a key such as `tunnel` exists already, add to it instead of writing a second one. Since your stack is running under Argo CD, switch off automated sync and leave it off until you've verified the result.